Whether an artifact installed as an app may ask a member for full access to the member's computer is shown by `artifact_app_full_access_enabled`. Requests for desktop features like keyboard shortcuts and notifications fall under a different flag, `artifact_app_permissions_enabled`. The ability to install artifacts as apps in Claude Desktop in the first place is reported by `artifact_install_as_app_enabled`. All three true/false values belong to the effective organization settings served by the Compliance API at `GET /v1/compliance/organizations/{organization_id}/settings`.